**Finished, or cut off?**

Emeka's podcast-notes server guesses whether a model reply is complete by checking for a final period. The trick misfires often.

His replies come from Model Context Protocol (MCP) Sampling, the feature through which a server requests a generation from the client's model. The result's `stopReason` says why sampling stopped, if known. The specification defines four values: `"endTurn"` (the participant yields the conversation to the other party), `"stopSequence"` (one of the requested `stopSequences` was encountered), `"maxTokens"` (the token limit was reached) and `"toolUse"` (the model wants to use one or more tools). Emeka can check for `"maxTokens"` to detect a cut-off. The list is non-exhaustive and implementations may provide arbitrary values, so his code needs a default branch.

Protocol version `2026-07-28` deprecates Sampling: existing implementations should migrate to LLM provider APIs, and new ones should not adopt it.